**Q: I set `CURL_BODY=""` in the claude-agent-sdk-python verify harness to test an empty download, but `download_cli.py` behaves as though it got a normal script. Why?**

The cause is shell expansion in the stub `curl`. That stub writes its output file using the `${CURL_BODY:-default}` form, which treats an empty value the same as an unset one, so the default script gets written in place of an empty file. The `verify` skill lists this as a gotcha. Its fix is a separate curl stub that leaves the output file (`$out`, the path passed with `-o`) empty:

```bash
: > "$out"
```

With that stub, you reach the empty-body branch of `download_cli.py`, where the body check should refuse the download without retrying.